**How does an MCP server announce Events support, and is `listChanged` something I always turn on?**

The server includes `io.modelcontextprotocol/events`, the identifier of the Beta MCP Events extension, under `extensions` in the capabilities that it returns from `server/discover`:

```json
{
  "result": {
    "capabilities": {
      "extensions": {
        "io.modelcontextprotocol/events": {
          "listChanged": true
        }
      }
    }
  }
}
```

Other fields of the result are omitted here. `listChanged` is conditional: set it if your server sends `notifications/events/list_changed`. The advertisement itself matters because clients aren't supposed to send `events/*` requests to a server that hasn't advertised the extension.